Verifying work against a spec file, summarizing how another codebase implemented its auth flow, and writing feature docs from git changes are three jobs that Anthropic offers as examples of what a Claude Code user might explicitly hand to a subagent. A subagent works in a separate context window and passes back only its result. Claude Code also calls subagents automatically, without being told. To judge whether delegation fits, people at Anthropic apply a mental test, quoted in the company's April 15, 2026 session management guide: "will I need this tool output again, or just the conclusion?"